A developer working on a real-estate listing tool tests prompts against the Claude API by editing a long cURL command. He is tired of carrying the URL and three headers along with every try.

The `ant` command-line tool has a command for this. `ant messages create` sends a Messages API request from the terminal, with flags for the model, the token limit and the message:

```bash
ant messages create \
  --model claude-opus-5-6 \
  --max-tokens 1000 \
  --message '{
    role: user,
    content: "Describe a sunny two-bedroom flat near a park."
  }'
```

Inside `--message`, the keys `role` and `content` and the value `user` are written without quotes, while the prompt text is quoted. The command has no credential flag, because the CLI uses his `ant auth login` sign-in, or `ANTHROPIC_API_KEY` if that variable is set. It prints the JSON response.